To find a drafted investigation memo on disk, look under `~/.claude/plugins/config/claude-for-legal/employment-legal/`, open the folder named `investigation-[slug]` for the investigation in question, and read `memo.md`. Put together, the location is `~/.claude/plugins/config/claude-for-legal/employment-legal/investigation-[slug]/memo.md`. That is where the memo draft is written by the internal-investigation skill, which belongs to the employment-legal plugin in Anthropic's claude-for-legal GitHub repository.